Steps 1–3 of standard Enterprise Frontier Safeguards (EFS) onboarding are checking that the customer is eligible, creating and marking the user profile, and waiting for Anthropic's approval. A second path, for customers who apply to Anthropic, replaces those three steps. It is the one to follow when Anthropic told the platform that its customers apply directly, and it requires neither the eligibility list nor the matching script.